Round five of tuning a Claude-powered farmers'-market stall finder has the highest pass rate in the report, yet the loop marks round three as best. The developer suspects a bug, then remembers that she asked for lower cost with the pass rate held.

Two separate settings in `_state.json` are at work in this eval hill-climbing loop. The report's headline is the first `binary`-kind entry in `metrics`, or `metrics[0]` when none is binary, so the list's order matters. The `best` round is chosen against `goal`, which records the metric or perf field being optimized, its direction, and the metrics that must hold:

```json
{ "goal": {"target": "cost_usd", "direction": "lower", "hold": ["pass"]} }
```

With `pass` as the headline and `cost_usd` as the target, the top headline score and the best round can differ.